Descript's philosophy for Underlord, its Claude-powered video editing agent, is that it should be a "co-editor to assist in creation, rather than a tool that can one-shot to a final result." Users stay in control while Underlord takes on the tedious work. In one collaborative workflow, a user asks Underlord to highlight parts of the script where an infographic might help, reviews the suggestions and pushes back. Aleks Mistratov, Head of AI Product, said such workflows "were impossible with one-shotting and workflows, and are far more possible now with the agent."